**Go, Java, Rust and PHP forms of `"budget": null`**

`"budget": null` in a session update removes the spend cap from a Claude Managed Agents (beta) session, and four SDKs express it with their own constructs:

* Go: `Budget: param.NullStruct[anthropic.BetaManagedAgentsBudgetLimitParam]()`
* Java: `.budget(Optional.empty())`
* Rust: `.budget(Nullable::Null)`
* PHP: `requestOptions: ['extraBodyParams' => ['budget' => null]]`

Whichever language sends it, the removal is one-way, and that session cannot receive a budget again. To retain a cap, change its value.